A Ruby script on a laptop can reach the Claude API without a secret written anywhere in its files. The credential lives outside the code, in one of three places: an environment variable named `ANTHROPIC_API_KEY`, one named `ANTHROPIC_AUTH_TOKEN`, or a sign-in profile from the `ant` CLI command `ant auth login`. The Anthropic Ruby SDK resolves these when the client is built with nothing passed to it, and that is the recommended local setup:

```ruby
client = Anthropic::Client.new
```